**Raw view: home of `user_location` and `max_content_tokens`**

The Raw view of an agent's configuration in the Claude Console is where two web tool settings of Claude Managed Agents (beta header `managed-agents-2026-04-01`) are edited: `user_location`, which localizes `web_search` results, and `max_content_tokens`, which caps the content that `web_fetch` includes in the context. Domain lists have their own controls. Allowed or blocked domains are set on the agent form, in the `web_search` and `web_fetch` rows of the Built-in tools card.